**Same download call in every language?**

*We have a Go backend, a PHP admin panel and some terminal scripts. Each needs to pull files that Claude's code execution tool produced. What do I call in each one?*

All of them go through the Files API endpoint `GET /v1/files/{file_id}/content`, where `file_id` identifies the created file. The spelling differs by SDK:

| Client | Call |
| --- | --- |
| Go, C# | `client.Files.Download()` |
| PHP | `$client->files->download()` |
| CLI | `ant files download` |
| Python, TypeScript, Ruby | `client.files.download()` |
| Java, Rust | `client.files().download()` |

Watch the small differences: Go and C# capitalize both names, while Java and Rust call `files()` as a method. Files that code execution creates in the Files API persist until you delete them, so each of your clients can download them later.